A designer's spending cap in a Claude Enterprise organization went up after her request was approved automatically. Her administrator, Kofi, typed a different figure by mistake, put the raised figure back, and assumed the cap would still drop on its own.

It will not. The read-only `auto_raise` field, returned by the Claude API's beta List Spend Limits endpoint (`GET /v1/organizations/spend_limits`, with `anthropic-beta: spend-limit-reads-2026-09-26`), tracks this temporary raise on a member's per-user limit. Setting the limit to a different amount before Anthropic reverts it, through the API or in claude.ai, ends the raise for good. The field becomes `null` and the limit is not reverted, even if a later write sets the raised amount again. Kofi has to lower the limit himself.

Setting the same amount would have left the raise in place, and the limit would still revert. A later period's automatic approval can start a new raise on that limit.